**Selecting the tunnel is only part of the address**

Which private server should receive the request, and at what path does it listen? The Claude Console needs both answers once you pick an MCP tunnel (research preview on Claude Platform) for a Claude Managed Agents agent. The first goes in **Subdomain**, which your proxy maps to one specific Model Context Protocol (MCP) server. The second goes in **Path** and follows what the server itself expects. Read the finished URL on the line labeled **Resolves to**.